**Credentials checklist before registering a bucket by SDK**

To register, check or attach a bucket for Enterprise Frontier Safeguards (EFS, beta) customer-owned storage from an Anthropic SDK, confirm the credential first. It has to come from an account with the admin role. It goes in `ANTHROPIC_AUTH_TOKEN`. It won't last long, so be ready to replace it whenever a call returns a 401 error. The credential that every one of these Admin API requests needs is an access token carrying the `org:admin` scope.